Programmatic control of Brave Browser is possible through Brave's AppleScript API. One extension in the Claude marketplace relies on this interface so that Claude can work with the browser's tabs, windows and navigation. Its listing says that it "uses Brave's AppleScript API to control the browser programmatically", and the extension is called Brave (AppleScript).